An inventory chatbot for a hardware wholesaler runs on Claude Fable 5.1. Its developer reorders the tool list and refreshes a stock count in the system prompt between requests. No request has been rejected so far, so he assumes these changes are harmless.

The Claude API runs a prefix check on thinking blocks, the blocks in an assistant turn that hold the model's thinking. A block passes only while everything ahead of it is unchanged. That covers three things: the system prompt, the tool list, and every earlier message. His harness changes two of them.

A clean error log doesn't settle the question, because failing the prefix check might or might not result in a 400 error. His code should be ready for both cases: a request that is rejected, and a failed check that produces no 400.